**How can my dashboard tell that a Claude Code plugin eval suite stopped early?**

Check `partial` in the JSON result of `claude plugin eval`, available as `aggregate-result.json` or through `--json`. When the suite didn't finish, `partial` is `true` and `partialReason` gives one of three values: `cost_ceiling`, `interrupted` or `auth_failed`.

The exit code lines up with these situations. Hitting the `--max-cost-usd` ceiling, or having your credential rejected before or at the first run, exits 2 and still writes the results. An interrupted run exits 130 with partial results written. Whatever the reason, leave partial results out of your trend charts, so filter on `partial` before plotting anything.